The Claude Console's question about end users decides how an application gets its first whole-application user profile for Enterprise Frontier Safeguards (EFS) on Claude Platform. For an application without an approved profile, there are two cases:

- **The Console asked.** A **No** answer with EFS selected creates or selects the profile for you.
- **The Console didn't ask.** You create an `application` user profile and request EFS approval for it.

One profile can cover the whole application when your answer about end users is No and you hold the key and bucket.